`/ship` in Claude Code needs a saved sign-in, usually a token, on gitlab.com, bitbucket.org, and Azure DevOps, whether the remote is HTTPS or SSH. If git already holds a sign-in that the host accepts, `/ship` can commit, push, and open the pull request immediately. It can also use an existing GitLab CLI (`glab`) sign-in to open the pull request. The exception is a Claude API key, a cloud provider, a Claude apps gateway, or a HIPAA-ready organization, where `/ship` doesn't push on these hosts.